**Briefing for a budget owner: what cheaper coding agents give up**

You asked what our Claude API coding agent loses if we cut its spend. We have three levers under review. Each trades capability for cost, and the published figures are directional until our eval confirms them.

| Lever | Expected saving | What it costs |
|---|---|---|
| Lower effort (less thinking and tool-call depth, on models that expose the setting) | Substantially lower cost per task at each step down | A few points of pass rate per step, single digits in Anthropic's published long-horizon coding runs |
| Task budget (a token allowance that the model sees and paces against; beta, not on every current model) | In coding measurements, cost per task fell by a much larger share than pass rate did | A few points of pass rate, with the loss growing as the budget tightens |
| Higher effort on hard user turns only | Routine turns run at the lower setting | A way to identify the hard turns |

**On effort.** The same runs showed the highest settings buying little for a large multiple of the cost, so those are the first levels we will question.

**On the budget figure.** We will log per-task token spend with no budget, begin at its 99th percentile and test in both directions. We cannot go arbitrarily low. Values under the documented floor are rejected, and a very tight budget can cause refusal-like behavior.

**On per-turn effort.** Where the application knows the task type, such as a rename versus a refactor, that label makes the decision. Elsewhere a classifier makes it, and we will count the classifier's own cost and errors against the saving. This lever ships only if it holds up on the eval.